**Q: Writing our Claude API setup for the Admin API rather than the Console wizard. Which values describe our Entra tenant as a token issuer?**

In Anthropic's Workload Identity Federation, that record is the federation issuer. For Azure managed identities that receive v2.0 tokens from Microsoft Entra ID, use these values and substitute your tenant ID:

```json
{
  "name": "azure-prod-tenant",
  "issuer_url": "https://login.microsoftonline.com/<TENANT_ID>/v2.0",
  "jwks": { "type": "discovery" },
  "max_jwt_lifetime_seconds": 86400
}
```

The `issuer_url` has to equal the token's `iss` claim exactly. Discovery mode works because Entra publishes an OIDC discovery document at that URL. The `86400` covers managed identity tokens, which can span 24 hours between `iat` and `exp`, though it also keeps a leaked token exchangeable for longer. Create one such record per tenant.